**Which ID goes in the URL when requesting artifact metadata**

Two similar identifiers appear in Claude API compliance data about artifacts: one of the form `claude_artifact_abc123` names the artifact, and one of the form `claude_artifact_version_abc123` names a specific version of it. The Get artifact metadata endpoint is addressed by the second kind. That version's tagged ID is supplied as a string in the `artifact_version_id` path parameter of `GET /v1/compliance/apps/artifacts/{artifact_version_id}`.